For availability, Claude has `check_brand_availability` and `check_domain_availability`; for comparison, it has `compare_marks`. Analysis is covered by `analyze_portfolio_risk`, `analyze_prosecution_history` and `analyze_ttab_proceeding`, the last of which takes its name from the Trademark Trial and Appeal Board (TTAB). All six tools belong to the GleanMark plugin, which appears in the Claude marketplace and gives Claude live access to USPTO trademark filings.